**Key discovery for Managed Agents grants, step by step**

Key discovery locates the keys that verify a Claude Managed Agents workload authorization grant, the beta JWT that identifies an agent and its organization. It starts only once the grant's `iss` matches a customer issuer that the authorization server stored. Three steps follow:

1. Read `/.well-known/openid-configuration` under the customer issuer URL.
2. Check that the `issuer` value in that document equals the same URL.
3. Fetch the keys from the location given in `jwks_uri`.

The customer issuer is the Anthropic URL that identifies the organization running the agents.